Choosing a model for a Claude Managed Agents agent that will reach an MCP server under its own identity means picking from twenty model IDs. Fourteen are `claude-fable-5-2`, `claude-mythos-5-2`, `claude-fable-5-1`, `claude-mythos-5-1`, `claude-fable-5`, `claude-mythos-5`, `claude-mythos-preview`, `claude-opus-5-6`, `claude-opus-5-5`, `claude-opus-5`, `claude-sonnet-5-6`, `claude-sonnet-5-5`, `claude-sonnet-5` and `claude-haiku-5-5`. The six 4.x IDs are `claude-haiku-4-5-20251001`, `claude-opus-4-8`, `claude-opus-4-7`, `claude-opus-4-6`, `claude-sonnet-4-6` and `claude-opus-4-5-20251101`. Together they make up the supported models for workload authorization grants (WAG), a beta on the Claude API that organizations must request.